**Building a custom check that runs when the security plugin does**

A developer who wants a check of their own to run after Claude edits a file, when a turn ends, or when Claude runs `git commit` can reach the same lifecycle points that the security-guidance plugin uses in Claude Code. The tool for this is hooks, with events such as `PostToolUse` and `Stop`. The plugin's own code is a working example of making a separate model call from a hook and feeding the result back to the session; it is published at https://github.com/anthropics/claude-plugins-official/tree/main/plugins/security-guidance.